**The inventory-planner gotchas reference**

`reference/gotchas.md` is a reference file belonging to the inventory-planner skill in Anthropic's small-business plugin, which lives in the GitHub repository anthropics/knowledge-work-plugins. It lists nine inventory mistakes and gives each one a reason it matters, a bad example and a good example. The file describes inventory errors as slow and expensive, because they surface as a missed sale or as a shelf nobody touches for two years.